A financial advisor's prospect who has handed over account statements then waits while the firm's analysts build a full proposal. To keep that person engaged, the Claude for Financial Advisors plugin from Anthropic has Claude write a short, friendly, prospect-facing note under three headings: What We Received, What Happens Next, and Who You'll Hear From, and When. The prospect-intake skill calls this note the What-to-Expect Memo, labels it C among its three outputs, and takes its skeleton from `templates/what-to-expect-template.md`.